Support ticket routing, as built on the Claude API, has Claude analyze the content of a ticket and place it in a category that was defined in advance. The categories can reflect the type of issue, its urgency, the expertise required to handle it, or other relevant factors. Because the input is mapped onto a predefined set of labels, routing counts as a classification task.